A stargazing app answers follow-up questions about a long sky almanac. Its monitoring script paints a turn green whenever the API reports no difference from the previous request, yet some green turns reuse no cached text at all.

The script reads half the picture. With cache diagnostics on the Claude Messages API, a request names the prior response in `previous_message_id`, and the API compares the two. When that ID is real and the response holds `diagnostics: null`, nothing diverged before the last cache breakpoint, which does not prove the cache was used. `usage.cache_read_input_tokens` settles it:

- A high count is a cache hit.
- A low or zero count means the requests matched, but no cache entry existed to read.

Green should require both the `null` and a high count. Opening turns, sent with `previous_message_id: null`, always return `null` and belong outside this rule.